**We're putting someone else's general-purpose AI into a product sold under our brand. My understanding is that the ai-inventory skill would treat us like the provider for that product. Have I got that right?**

You have. The ai-inventory skill in the ai-governance-legal plugin of Anthropic's claude-for-legal repository calls this EU AI Act role "product manufacturer." Its test is that you put a general-purpose AI system, or another AI system, into a product under your own name or trademark. The skill says a product manufacturer is treated as the provider for the product. As with any role it records, the basis is tagged `[verify against current AI Act text]`, and the lawyer owns verification.